**I added our planning Google Doc to a Claude project last month and we've rewritten half of it since. Do I have to remove it and add it again so Claude sees the changes?**

You don't. Google Docs added to Claude chats and projects through the Google Drive connector sync directly from Google Drive, so Claude is working with the latest version of the document, not a copy frozen on the day you added it. The same holds whether the Google Doc went into a single chat or into a project's Files. For projects, the Drive option is available only in private projects and is disabled in shared ones.